# Worked example: which trailers end up on a commit

An operator runs a Claude Code self-hosted runner (self-hosted environments are in public beta on Team and Enterprise plans) on v2.1.280 with `--configure-git`. Dana creates a session, and `CCR_SESSION_ACCOUNT_EMAIL` holds her address. A trailer is a labelled line at the end of a commit message, and two kinds matter here.

**A commit that Claude makes in the session.** The runner has pointed `core.hooksPath` at its own directory, whose `commit-msg` and `prepare-commit-msg` hooks add a `Co-authored-by:` trailer built from Dana's email. Claude Code also instructs Claude to finish the message with `Claude-Session: <url>`.

**A commit from the operator's `post-session` lifecycle hook.** On v2.1.280 or later, this commit is signed as the session, but it gets no `Co-authored-by:` trailer. A commit from a `checkout` hook is handled the same way.

Now vary the setup:

| Change | Result |
|---|---|
| `CCR_SESSION_ACCOUNT_EMAIL` is unset | The `Co-authored-by:` trailer is omitted. |
| The image already sets `core.hooksPath`, and the runner doesn't use Anthropic-managed git (Anthropic serving git for its sessions) | The image's setting stays, the runner's hooks aren't installed, and a `[runner:git]` warning is printed. |
| The runner starts without `--configure-git` | Claude still receives the `Claude-Session: <url>` instruction, which doesn't depend on the flag. |

Suppose the team wants Dana credited as co-author but doesn't want session links in its history. The operator keeps `--configure-git`, opens `~/.claude/settings.json` on the runner host, sets `attribution.sessionUrl` to `false`, and restarts the runner. That turns off the session trailer instruction.